**Briefing: reported results of Claude Enterprise at TRY**

**Subject.** Anthropic's customer case study describes TRY as Norway's largest communications group and its leading advertising and marketing group. More than 400 creative professionals work there, and the product in use is Claude Enterprise. All results below are as reported in that case study.

**Headline figures.**
- Time spent on routine tasks fell by 30%, which freed teams for higher-value creative and strategic work for customers.
- Proposal development became 40% faster.
- Creative, strategy and technical teams implemented over 50 use cases.

**Operational changes.** Research processes that had previously taken days were completed in hours. First drafts improved in quality and needed fewer revisions.

**New business.** TRY gained capacity to respond to RFPs (requests for proposal) and other new business opportunities. Its proposals were described as more competitive, with deeper insights and clearer articulation of value.

**Staff.** Creative and strategic employees carried a smaller administrative burden. The case study links this to new opportunities for professional development in AI-augmented workflows and to greater job satisfaction through a focus on more meaningful work.

**Internal agents.** Employees built numerous specialized AI agents with Claude for creative, strategic and operational functions. The volume created an organizing problem, which Kaare Øystein Trædal, CCO at TRY, put in these words: "So many agents have been created across the company that we need to group them or implement a naming convention so people can orient themselves towards the right ones."